Team or department isolation is a Claude Platform workspace pattern in which each group gets its own workspace for cost allocation and access control. An engineering team might have developer access, a data science team its own API keys, and a support team limited access for customer tools. The pattern is built from workspace roles and API keys. Both work differently on Claude Models on Google Cloud (Anthropic managed) and Claude Platform on AWS, so check how access works on those platforms before planning the workspaces.